A newly hired associate has no holdings on file yet for a household. He would like the prep document to show a stress test anyway, and suggests using a typical mix of funds clearly marked as an example.

The `/pre-meeting` skill in Anthropic's Claude for Financial Advisors plugin rules this out. It tells Claude never to save a portfolio built on positions that the advisor didn't supply. The only book allowed is the portfolio platform's holdings, the custodian's holdings where the custodian supplies the shared figures, or an upload or paste from the advisor, along with any proxy or exclusion that the advisor named for a position that wouldn't resolve. Stand-in, sample or illustrative positions are barred under any name, however clearly labelled. With no holdings of the household's own, Claude is to omit the analytics source, as it would an unconnected platform, and say so.